**What happens to compute when a Slack thread with Claude goes quiet**

Replying in a Slack thread that has gone quiet causes Claude Tag to build a new execution environment, because the earlier one was released when activity stopped. Separate threads don't share this environment either, as the allocation is one per thread. These short-lived, per-thread environments are Claude Tag's ephemeral sandboxes, and the infrastructure underneath them is the one that also powers Claude Code on the web.